**Runbook: adding a linked Claude organization to your project tagging**

Follow these steps when another Claude organization is linked under your parent organization and its claude.ai projects should receive project tags through the API.

1. **Obtain a key for the new organization.** Project tag requests use an Admin API key. The key that you use for an existing organization won't serve the new one, because each linked organization needs its own.

2. **Send the beta header.** Project tags are in beta, and the beta header is `ce-project-tags-2026-10-09`.

3. **Pull a first batch of IDs.** Ask someone whose role can view spend by project to open the spend by project or tag page under **Organization settings** in claude.ai, group by project, and choose **Export CSV**. The **Project ID** column holds the values you need. Both classic projects and projects in the new projects experience are included, provided they had spend in the chosen period, up to the last 30 days. Rows for projects that aren't open to the whole organization read **Private project** where the name would be.

4. **Ask about trusted devices.** Find **Require trusted devices** under **Remote sessions** on the **Capabilities** page of **Organization settings**. While it is on, a private project that someone creates on a trusted device can begin life protected. Ask whether it was ever on, since such a project remains protected after the setting is turned off.

5. **Record what you can't discover.** A protected project belongs to the new projects experience and can be used only on devices that people registered as trusted. It keeps its tags, but an Admin API key isn't tied to a device, so requests for those tags return `404`. No API lists protected projects.